The Microsoft Dataverse plugin's listing illustrates data tasks with example prompts that a user can give a coding agent in plain English. One is a query: "Show me my open deals over $100K closing this quarter". Another loads data from a file: "Import this CSV into the contacts table". A third removes records in bulk: "Bulk delete activities older than 2024".